**I only deleted the oldest turns of the chat and never edited the recent ones. How can the recent turns' thinking be what fails?**

On Claude models with preserved thinking, thinking depends on what came before it. The Claude API's prefix check fails when the system prompt, the tools or an earlier message has changed in a way that invalidates later thinking. Once your code cuts the oldest turns, or swaps them for a summary, the messages that a kept turn's thinking followed are gone. The kept turn is untouched, yet its thinking fails the check and the request can get a 400 error.

You have two ways out. Remove the thinking from the turns you keep, or send `"drop_block"`, which needs the `thinking-binding-controls-2026-08-01` beta in the `anthropic-beta` header.